`breakdown-to-next-report`, in Anthropic's Claude for Manufacturing plugin, takes four kinds of input. The breakdown event comes from a user report or a maintenance work order, by conversation, CMMS (computerized maintenance management system) connector or maintenance export, and covers the asset, time down, symptom and fault codes. The sensor window around the failure is a CSV from a historian export, scheduled or on demand. Technician photos are images, uploaded or taken from M365 (Microsoft 365). Everything else is whatever `breakdown-diagnosis` and `daily-production-report` read themselves.